**Q: Does `claude-mythos-preview` work with structured outputs, or only the numbered Mythos releases? Same question for older Fable.**

`claude-mythos-preview` is supported. Structured outputs, the Claude Platform feature that makes a response follow a JSON schema supplied with the request, are available on seven models across the two families.

Claude Mythos has four supported IDs: `claude-mythos-5-2`, `claude-mythos-5-1`, `claude-mythos-5` and `claude-mythos-preview`. Claude Fable has three: `claude-fable-5-2`, `claude-fable-5-1` and `claude-fable-5`. Support on Fable therefore includes `claude-fable-5` and `claude-fable-5-1` along with `claude-fable-5-2`.

To use one from the Python SDK, set it as `model` in `client.messages.parse()`, pass a Pydantic class as `output_format`, and read the result from `response.parsed_output`.